**Opus, Sonnet and Haiku support**

Opus, Sonnet and Haiku models all appear among those supported by Anthropic's Claude Platform tutorial on thinking across tool calls, in which an agent reasons between tool calls:

- Opus: `claude-opus-5-6`, `claude-opus-5-5`, `claude-opus-5`, `claude-opus-4-8`, `claude-opus-4-7`, `claude-opus-4-6` and `claude-opus-4-5-20251101`
- Sonnet: `claude-sonnet-5-6`, `claude-sonnet-5-5`, `claude-sonnet-5` and `claude-sonnet-4-6`
- Haiku: `claude-haiku-5-5` and `claude-haiku-4-5-20251001`

That makes seven Opus, four Sonnet and two Haiku IDs. The tutorial's own code calls `claude-opus-5-6`.